Five thousand activities is the most that a single Activity Feed response from Anthropic's Compliance API can hold, and 100 is the cap when the client expresses no preference. Within those results the latest activity leads, and a tie between two identical `created_at` timestamps is broken by activity ID. The query parameter that moves the cap between responses is `limit`.